Lena is new to the operations team at a furniture maker and is reviewing two Claude Managed Agents agents. One should be able to start workflow runs and the other should not. She wants to know how each choice is written in Terraform.

The Anthropic Terraform provider handles this in the `anthropic_beta_agent` resource through `multiagent.multiagent_20261001.workflows`, which sets whether the agent can start workflow runs and defaults to enabled. It has two optional nested attributes. `disabled` has no fields. `enabled` accepts the optional `inline_agents` and `predefined_agents` attributes, which govern the agents a run's plan can define or use.

```terraform
# workflow runs allowed
multiagent = { multiagent_20261001 = { workflows = { enabled = {} } } }

# workflow runs not allowed
multiagent = { multiagent_20261001 = { workflows = { disabled = {} } } }
```

Since both inner attributes are optional, an empty `enabled = {}` is valid.